Declaring an MCP server and authenticating to it are separate jobs in Claude Managed Agents, done on different objects. The declaration belongs to the agent and has just three parts, `type`, `name` and `url`, inside the `mcp_servers` array. A token has no place in that entry. Authentication is supplied per session: every MCP server should have a credential stored in a vault, and the session picks that vault up through `vault_ids`.